**Where a relative plugin path begins**

Consider a Claude Code plugin at `my-marketplace/plugins/my-first-plugin` and a catalog file at `my-marketplace/.claude-plugin/marketplace.json`. The path that locates the plugin is `./plugins/my-first-plugin`, counted from `my-marketplace/` and not from the folder holding the JSON file, so it should not climb upward with `..`. That starting directory, the one containing `.claude-plugin/`, is called the marketplace root. The path itself goes in the plugin entry's `source` field:

```json
"source": "./plugins/my-first-plugin"
```